**Inventory: the layers of defense in MagicSchool's student-facing AI**

Chris Rohlfs, Staff Data Scientist for AI Trust, Safety, and Quality at the K-12 AI platform MagicSchool, names boundary-pushing as a challenge of classroom moderation: students naturally explore and test limits. He said the AI therefore needs to be robust and to keep to MagicSchool's strict guidelines for safety, fairness, and educational value. The company relies on several safeguards, which Rohlfs and Senior Product Manager Keanon O'Keefe described in a Q&A with Anthropic.

**During the conversation**
- Regular in-chat reminders tell students about the AI's role and its potential inaccuracy, and prompt them to take a break.
- Structured prompting around each tool, kept separate from the moderation layer, enforces boundaries and task focus.

**On each message**
- Messages are moderated in real time as a student uses a tool. The text is sent via the API to Claude Haiku 4.5 acting as an LLM Judge, a model that evaluates the message. A flag from the judge or from another MagicSchool moderation tool alerts the teacher immediately.

**Over time**
- An auto-eval pipeline flags issues that arise from model and usage drift.
- Regular testing covers real and edge-case scenarios.

Rohlfs positioned the Haiku 4.5 layer as an additional check within these multiple layers of defense. He said MagicSchool validated it against established external benchmarks and against its own user data. By the company's findings, it flagged concerning cases accurately, did not overflag benign content, and beat alternative moderation services at the speed and volume MagicSchool needs.